**What event rates MCP Events is built for**

A new email, a push to a repository or a production incident is the kind of occurrence an agent reacts to through the Model Context Protocol (MCP) Events extension. The design target is human-scale and automation-scale rates, chosen so that SDKs remain manageable. Streaming media does not fit, as its backpressure, framing and transport needs are of another kind. SEP-3415 (2026-10-05) therefore declares multimedia and high-throughput streams out of scope and leaves any media primitive to a proposal of its own.